First drafts and revisions come from the same Python function in the Claude Cookbook evaluator-optimizer recipe (December 2024). With no context, the prompt is `f"{prompt}\nTask: {task}"`. With context, it becomes `f"{prompt}\n{context}\nTask: {task}"`, so the context sits between the instructions and the task. After `llm_call` sends the prompt to the model, the contents of the `<thoughts>` tag and the `<response>` tag are returned as a pair. That function is `generate`, and its `context` parameter defaults to an empty string.

```python
thoughts, result = generate(generator_prompt, task)           # first attempt
thoughts, result = generate(generator_prompt, task, context)  # revision
```